"Which of our teams still run the old version of this dependency?" An infrastructure lead at a media company asks this while looking at an organization with many separate deployments, and she does not want to open each one by hand.

In the Pulumi plugin for Claude, the `package-usage` skill addresses that question. It tracks which stacks across a Pulumi organization use a specific package, and at what versions. The plugin's listing names cross-stack audits as a use, meaning checks that span many stacks and not just one. It also names identifying outdated or unmaintained package versions across many stacks. The lead's question is about one package throughout the organization, which is the scope this skill describes, so she would name that package and ask Claude which stacks use it and at what versions.